A research assistant's simulation works normally on the lab's Linux server but breaks once it is confined, and he finds no report of what was denied.

Anthropic Sandbox Runtime (srt) uses bubblewrap on Linux, and bubblewrap doesn't provide built-in violation reporting. The srt README recommends `strace`, which traces system calls. Blocked operations return `EPERM`, so he filters the trace for that error, replacing `<your-command>` with his simulation:

```bash
# Trace all denied operations
strace -f srt <your-command> 2>&1 | grep EPERM

# Trace specific file operations
strace -f -e trace=open,openat,stat,access srt <your-command> 2>&1 | grep EPERM

# Trace network operations
strace -f -e trace=network srt <your-command> 2>&1 | grep EPERM
```

The first command shows every denied operation. The second narrows the trace to file operations, and the third to network operations.